**Decision guide: what to do after a first competitive teardown in Claude Cowork**

Once Claude Cowork has produced a feature and positioning matrix and a gap brief, four follow-ups are available. They solve different problems and can be combined.

**You will redo the teardown each quarter and want the context to persist.** Create a project from the working folder, the folder that holds your product files and receives Claude's output. The project keeps the competitor list, instructions and memory attached.

**You want the method to reflect your own standards.** Treat the `/competitive-brief` skill from the Product Management plugin as a starting point. Either customize it with your practices and expertise, or save the finished task as a skill of your own:

```
Make what we've done in this task so far into a skill, or edit the /competitive-brief skill with my feedback.
```

**You want the refresh to run on a schedule.** Ask Claude to set up a scheduled task, or open Scheduled in the sidebar. A sample request:

```
Set up a scheduled task for every Monday at 9am: if a new quarter folder exists under Product/competitive, run /competitive-brief, write the matrix and gap brief there, and post a one-line summary of new exposed cells.
```

The check is weekly, and the run is conditional on a new quarter folder existing.

**You want colleagues to use the same analysis.** Share the customized `/competitive-brief`. It carries your competitor set, matrix taxonomy and scoring language, so PMs, marketers and sellers read the market against the same grid.